**Briefing: the TaxAct plugin in the Claude marketplace**

TaxAct is a plugin listed in the Claude marketplace, at claude.com/marketplace/plugins/taxact. The listing page carries an "Add to Claude" link, which opens in a new tab, for users who want the plugin in Claude. Under the plugin's name sits a short tagline: "Estimate your refund, and check what documents you need".

The description below the tagline is slightly longer and adds a third activity. It reads: "Compare filing costs, estimate your refund, and check what documents you need." By the listing's own account, then, the plugin covers the cost of filing, the size of a tax refund, and the paperwork a user has to have.

A plugin's tools are the named functions that it supplies. TaxAct's listing shows eight of them, in this order:

1. `compare_filing_costs`
2. `estimate_taxes`
3. `connect_with_expert`
4. `tax_document_checklist`
5. `ask_tax_question`
6. `find_interview_topic`
7. `tax_deadlines`
8. `explain_tax_document`

Three of these names echo the description closely. The name `compare_filing_costs` repeats its first phrase almost word for word, `estimate_taxes` sits nearest to the refund estimate, and `tax_document_checklist` corresponds to checking which documents are needed. The other five names refer to subjects that the description does not mention: experts, tax questions, interview topics, deadlines and the explanation of a tax document. The listing gives each tool by name only.